# Whose Severity Scale Applies in claude-tag-oncall

The claude-tag-oncall plugin, in Anthropic's `anthropics/claude-tag-plugins` repository, gives Claude Tag a set of oncall skills for Slack. One of them, `incident-investigate`, comes with investigation checklists that include guidance on severity, meaning how serious an incident is judged to be. That guidance begins from the observation that every organization names its severity levels differently and draws the lines between them in different places.

For that reason the team's own definitions come first. The setup skill, `oncall-init`, learns how a team's oncall works and writes the team's section of the oncall memory, which is kept in the workspace-wide notes that Claude Tag rereads at the start of every conversation. On severity, that section holds the team's levels, what each level means for that team, who declares an incident, and how often status updates go out. The checklists tell Claude to use those levels in the team's own words, and they override the generic advice.

The generic advice has two uses: reasoning towards a guess when the oncall memory says nothing on the matter, and arguing for a particular level. It consists of four questions, asked roughly in this order:

1. How broad is the user impact?
2. Is it growing?
3. Is data, money, or safety at risk?
4. Is there a workaround, and is margin left?

The skill also divides the authority. Claude may recommend a level, or recommend changing one, but the declaration belongs to a human, specifically whoever the oncall memory names for that job on that team.